Precedent transactions appear in S&P Global's Corporate Development tear sheet (tear-sheet skill, anthropics/financial-services) when the M&A tools return recent deals involving the company's peers or the same sub-sector. The columns are Date, Target, Acquirer, EV ($M), EV/Rev and EV/EBITDA, with EV meaning enterprise value. They are framed as context: "Recent transactions in [sub-sector] have valued targets at X–Yx revenue." If the tools have no such data, Claude is told to note "Precedent transaction data not available from data source" rather than omit it silently, and not to fabricate multiples.